**Why a background process vanished mid-task**

Suppose a process launched by one of Claude's shell commands is no longer running, an exported variable is unset, and the working directory has been lost. All three are the expected result of a restarted session, which starts clean. The application produces that state by killing the old shell process and starting a new one, after which it tells Claude the restart happened through a `tool_result`. In the Claude API bash tool (`bash_20250124`), the input that asks for this is `{"restart": true}`.